# Troubleshooting: files don't move between Claude and an MCP server

These entries apply to connectors that use the experimental `io.modelcontextprotocol/files` extension. A target is the object in the server's response that says where Claude sends or gets one file.

**Every upload in a response is refused, though only one target looks wrong.** When an upload target's host, query, header, or field breaks a rule, Claude refuses the entire response, including the targets for the other files. Inspect each target.

**A download is missing from the result, or the result became an error.** These are the two outcomes when a download target breaks one of those rules.

**The address may be at fault.** Confirm `https` on port 443, a host name that resolves to public IPv4 addresses, and a certificate from a public certificate authority. The TLS setup must offer 1.3, or 1.2 with an ECDHE suite using AES-GCM or ChaCha20-Poly1305. Prefer a host on a domain that you own.

**The URL is valid but the transfer fails.** Look for a redirect, which fails the transfer. Also remove any sign-in page, bot challenge, or filter on `User-Agent` or source address in front of the URL.

**Targets with `credentials` set to `"include"` are refused.** Claude refuses them when it calls the server without an `Authorization` header, when the listing says that the connector handles personal health data, and for some other connectors. Switch to `"omit"`.

**Transfers stopped for many accounts at once.** Check whether any instance answered `server/discover` with an error such as `-32601`. Claude can then stop using the extension with the server, even for other accounts, for about a day after the last error. Error `-32022` and a `401` for a missing or expired token don't have this effect.